**Q: I need to justify a retrieval layer to my manager. Isn't RAG purely a cost trick for a Claude support bot?**

Cost is only one of three benefits. Retrieval Augmented Generation (RAG) means retrieving the information relevant to the current query rather than placing all possible context in every prompt. In support use cases, implementing it has been shown to raise accuracy, shorten response times, and lower API costs.

Keep the condition attached when you make your case: those results apply to systems with extensive context requirements. If your Claude customer support chatbot has to draw on a large body of information, it fits that description. For a worked example, see the RAG recipe at https://platform.claude.com/cookbook/capabilities-retrieval-augmented-generation-guide.